While a return to the old release remains possible, stored MCP results should stay within 100 KiB on self-hosted Claude Managed Agents 0.20.0 upgraded from 0.16.0 or earlier. A session that holds anything larger can be ended for good by a rollback. The cap can go once 0.20.0 is certain to stay and server memory is sufficient for results as large as 8 MiB. Until then, enforce it with `mcp.max_result_bytes` at `102400`.